Priya builds a language-tutoring app and registers each learner with Anthropic. Her parser checks whether each customer detail exists in the response before reading it, and she wonders whether Anthropic has confirmed the country she sent.

She is reading `external_user_details` in the `UserProfile` object that the Claude API returns from Create User Profile (`POST /v1/user_profiles`). A user profile is a record of an entity her platform serves. The details in it are what the platform stated, and Anthropic does not verify them. All seven fields are always present, so she should test for `null`, which means her platform has not yet supplied a value:

```json
"external_user_details": {
  "account_status": "active",
  "country": "US",
  "email_hash": null,
  "entity_type": "business",
  "name_hash": null,
  "onboarded_at": "2024-11-02T08:15:00Z",
  "reference_id": "user_12345"
}
```

The whole object is absent under the legacy `user-profiles-2026-03-24` and `user-profiles-2026-08-18` beta headers.